**Q: I assume Anthropic's guide on scaling agentic coding is based on outside analyst surveys. Correct?**

That doesn't match how Anthropic describes it. According to Anthropic, "Scaling Agentic Coding Across Your Organization" rests on two things: insights from Anthropic's Applied AI team, and lessons learned from Anthropic's customers. The best practices in the guide, which concern rolling out agentic coding tools such as Claude Code across an engineering organization, draw on what that internal team knows and on what came out of customers' experience. In the guide's own words, it is "Based on insights from Anthropic's Applied AI team and lessons learned from our customers."